**Browser use inherits computer use's agent limitations**

The browser use tool (`browser_toolset_20260801`) lets Claude navigate, read, and interact with webpages in a browser that the developer's application runs. It shares the general agent limitations of the Claude API's computer use tool, which gives Claude control of a full desktop. Three carry over: latency, vision accuracy, and prompt-injection risks. Working inside a browser instead of a whole desktop doesn't remove any of them, so an application built on browser use has to account for all three.